Message threads and schemas are two request properties that can stop server-side fallback, the Claude API beta for retrying refused requests on another model, from reaching a fallback model. On a message thread, the API might skip a fallback model; sending the full conversation without a thread lets the request fall back to the skipped model. Separately, some requests that carry a schema, through structured outputs or strict tool use, get no fallback.